**The `id_tokens:` block in the Claude Code Agent Platform job for GitLab**

The `id_tokens:` block tells GitLab to mint an OpenID Connect (OIDC) token for a job. In the example job that runs Claude Code on Google Cloud's Agent Platform (GitLab CI/CD integration, beta), GitLab exposes that token as `GITLAB_OIDC_TOKEN`:

```yaml
id_tokens:
  GITLAB_OIDC_TOKEN:
    aud: https://gitlab.example.com
```

Set `aud` to the audience value you configured on the Workload Identity Pool provider in Google Cloud. Your GitLab instance URL is one example of such a value.